**Live connections survive, restarted connectors need the new token**

An MCP tunnel's established connections stay up when its token is rotated, because the previous token stops being valid only for new connections. The difference shows at restart: from then on, the connector has to be given the fresh value. This is how the Claude Admin API's beta Rotate Tunnel Token call behaves, at `POST /v1/organizations/tunnels/{tunnel_id}/rotate_token`. That route is deprecated and due for removal after a migration window, with `/v1/tunnels` on the Claude API replacing it.